**Who is responsible for what when web search runs?**

*I'm sketching an architecture for a Claude API app. For web search, which boxes are mine: running it, feeding results back, catching failures?*

Web search is a server tool, and those jobs sit on the API side. Claude runs a server tool internally and folds the results straight into its response, with no additional user interaction. If the tool hits an error, such as a network issue during the search, the API returns that error inside the tool's result block.

One case does involve you. A response can hold a client `tool_use` block together with a `server_tool_use` block that has no result yet. Then you reply with only the client tools' `tool_result` blocks and the same `tools` array, and the server result arrives in a later response.